Auto mode was set to reach beyond Claude Code, according to an Anthropic update dated October 22, 2026. Anthropic said it would roll out the following week as the default for new sessions in most Claude apps on Pro, Max, and Team plans. Rather than asking the user to approve each action, an automated check reviews them: safe actions go ahead, and risky ones are blocked while Claude looks for another route. Enterprise admins, Anthropic added, would get an email before auto mode became the default for their organizations.